**A customer reopened the Claude approval link from an old tab and saw an error page. Our callback logged nothing. I thought OAuth errors always come back to the redirect URI?**

Not this one. In Claude Platform OAuth (beta), your back end can send the authorization parameters as a pushed authorization request (PAR) and get back a `request_uri`. That value lasts 10 minutes and works once. When it has expired or has been used already, `auth.claude.com` shows its own error page and leaves the browser there, so your redirect URI receives nothing.

The old `request_uri` can't be used again. Start over by sending a fresh request to `https://auth.claude.com/v1/oauth/par`, then send the customer to the approval page with the new `request_uri`.